**Reply to a colleague: "We already have an Anthropic API key, so aren't we on Google Cloud Claude?"**

Hi Tomás,

Not yet. Our backend sends requests to `api.anthropic.com` with an API key, and that traffic uses neither Claude Models on Google Cloud (Anthropic managed) nor Claude Models on Google Cloud (Google managed). Anthropic does publish steps for moving calls like ours from an existing Anthropic organization to the Anthropic managed offering.

On either offering, four things would hold. We would authenticate with Google Cloud credentials, including Application Default Credentials, with access to each offering granted separately through its own IAM roles. Charges would appear on our Google Cloud bill. Our code would use the Anthropic SDK for its language. Claude 4.6 and later models would keep their Claude API IDs.

You asked what happens to organizations and consoles. Anthropic managed means a new Anthropic organization for our project, managed in the Claude Console at `platform.claude.com`, which we would open from the Google Cloud console. Google managed involves no Anthropic organization, and we would manage it in the Google Cloud console.

As for limits and invoices, Anthropic manages rate limits on the Anthropic managed offering, and billing goes through Google Cloud Marketplace. On the Google managed offering, Google Cloud manages the rate limits and bills the charges as Agent Platform usage.

Picking one does not close off the other. Moving between the two offerings works in both directions, and we would follow the steps written for whichever offering we were moving to.

Best,
Amara